After a summer festival ends, its schedule app should stop calling Claude, but the events company has many workspaces and nobody remembers which one holds the registration. There is no need to search them one at a time. The app uses App Attest through Claude for Foundation Models, the beta Swift package for the OS 27 betas, and its registration is an app integration in the Claude Console.

The App integrations page at `platform.claude.com/keys/app-integrations` lists integrations from every workspace in the organization. A **Workspace** column names the workspace each one belongs to, and the **Workspace** filter reduces the list to one workspace. At the end of the festival app's row, the three-dot **More actions** menu offers **Revoke**, which is followed by a confirmation.

Checking the row twice is worthwhile: revocation is permanent and covers all of the integration's bundle IDs.